Adding Anthropic's AWS account is the remedy for one particular failure of customer-owned storage on Amazon S3 in the Enterprise Frontier Safeguards (EFS) beta. Picture a bucket whose IAM roles are unchanged and whose KMS key is enabled, yet Anthropic is kept out after a policy change in AWS. The place to add the account is the thing now blocking it, the AWS organization policy.